Two new hires open help desk tickets on their first morning. One can't get through `/login` in Claude Code, and the other fails while sending a prompt. The technician sees different wording and assumes two separate faults.

They are the same failure: Claude Code couldn't verify the TLS certificate it received. On API requests, the message starts like one of these lines and then says what to fix:

```text
Unable to connect to API: SSL certificate verification failed (UNABLE_TO_GET_ISSUER_CERT_LOCALLY). The certificate isn't trusted. ...
Unable to connect to API: SSL certificate verification failed (SELF_SIGNED_CERT_IN_CHAIN). The certificate isn't trusted. ...
```

During `/login` and the startup connectivity check, it reads differently:

```text
SSL certificate error (UNABLE_TO_GET_ISSUER_CERT_LOCALLY). The certificate isn't trusted. ...
```

The technician can treat both tickets as certificate trust problems, reading the rest of the API message for the fix it names.